**Memory store attachment happens once, at creation**

A memory store in Claude Managed Agents (beta) is a workspace-scoped collection of text documents that carries an agent's knowledge from one session to the next. A session receives its stores as entries in the `resources` array (`Resources` in C# and Go) of the request that creates it. That request is the only chance to attach them. File resources do not share this restriction, but memory stores do: the platform does not support adding a store to a running session or removing one from it.